To get the latest dated version of tool search on the Claude API without writing a date, set `type` to the alias `tool_search_tool_bm25` or `tool_search_tool_regex`. The dated forms are `tool_search_tool_bm25_20251119` and `tool_search_tool_regex_20251119`. Choosing between BM25 and regex is a choice between two search algorithms that shipped at the same time, so one should not be read as an upgrade of the other.